**Pathmode**

Pathmode is a plugin listed in the Claude marketplace on claude.com. It connects AI agents to a product team's Intent Layer, which is the name that the Pathmode listing gives to what the agents connect to. According to that listing, the connection gives agents three things: strategic context, dependency graphs and implementation prompts. The connection is made through the Pathmode MCP Server.